Coming back from a long afternoon of meetings, Noah, a mobile developer, finds that a comment he sends from his release-notes page no longer reaches Claude Code. The page is an artifact, a live web page on claude.ai, and Claude Code v2.1.228 or later watches it for comments after publishing. His session shows this line:

```text
Stopped watching Artifact: <name>
```

The line is followed by `(idle)`. A watch that Claude Code started on its own can end after several hours without activity. To restart the watch, Noah asks Claude to republish the artifact. The same fix applies when the message is followed by `(connection lost)` or `(made room for a newer watch)`. Afterward, `/tasks` shows the artifacts his session is watching.